**The tool runner's reach when a toolset call fails**

The tool runner, which runs the agentic loop in Claude's Python and TypeScript SDKs, reacts to a failed call from the beta browser or computer toolset by skipping some of what remains in that turn. Only later calls to the same toolset are skipped. If a `computer` call fails, the turn's remaining `computer` calls are dropped, and its `browser` calls aren't skipped on that account. A failed `browser` call is treated the same way and affects only later `browser` calls.